**Securing the webhook endpoint of a Zoom Team Chat integration**

The partner-built Zoom plugin in the GitHub repository anthropics/knowledge-work-plugins is a Claude plugin for planning, building, and debugging Zoom integrations. Its team-chat skill includes a page titled "Security Best Practices", and three of that page's recommendations concern webhooks. A webhook is an HTTP request that a service sends to an application's endpoint, which is the address where the application receives such requests. The payload is the data that the request carries.

The first recommendation deals with the request itself. Incoming webhook requests should be verified, and the page names the method to use: Zoom's verification mechanism for Team Chat subscriptions.

The second recommendation deals with what the request contains. The page's wording is: "Treat webhook payloads as untrusted input; validate fields before using them." Verification and validation are listed as two separate items, so an integration that follows the page does both. It verifies the request through Zoom's mechanism, and it also checks each payload field before the application relies on that field.

The third recommendation appears under the page's Operational heading rather than its Webhooks heading, but it applies to the same part of the system. Developers are advised to add rate limiting on their webhook endpoint. Rate limiting means capping how many requests an endpoint accepts over a period of time.

Taken together, these three items cover the request, its contents and its volume: a Team Chat webhook endpoint built to this guidance verifies requests with Zoom's mechanism, validates payload fields before use, and is rate limited.